**Decision guide: connector problems during a grow-pipeline run**

Grow-pipeline is a skill in Anthropic's small-business plugin that has Claude research a market, build a prospect list, draft outreach and log it. It uses connectors, which are links to outside tools; Apollo (or Clay) plus HubSpot is the full path. The right response to a connector problem depends on which of four situations applies.

**A connector fails mid-run.** If Apollo, HubSpot or the mail connector fails, Claude is to name the one that failed and ask the owner to choose among three options: retry, fall back to files, or stop.

**Apollo is not connected at all.** The run continues. The skill tells Claude not to treat missing Apollo as a blocker, because web research combined with a customer export is a designed path.

**The owner prefers Notion or Canva output, but that tool is not connected.** Normally a notion preference produces a Notion page through the connector, at a named destination and never overwriting, and a canva preference produces a Canva Doc through the Canva connector, as a new design each run, named with the date, with tables turned into lists. Without the connection, Claude delivers the visual artifact (the skill's default HTML page) and says that the missing connector is why.

**The owner wants a tool that isn't connected or listed.** The connectors that grow-pipeline names are "the tested paths, not a wall." Claude offers the `build-connector` skill, which checks the connector directory first and otherwise connects through Zapier. It never hand-builds against a raw API. After the connection exists, the tool works in grow-pipeline like any other optional connector and is subject to the same approval gates.